**Questions and answers: usage and cost analytics in the Anthropic Python SDK**

*Which beta methods report an organization's usage and cost?*

There are six, all under `client.beta.organization.analytics`, and they come in three pairs with one usage method and one cost method in each. Every one is called as `list(**params)` and sends a GET request.

*What does the shortest-named pair return?*

`client.beta.organization.analytics.usage.list(**params)` requests /v1/organizations/analytics/usage and returns `SyncReportPageCursor[BetaAnalyticsUsageItem]`. Its partner, `client.beta.organization.analytics.cost.list(**params)`, requests /v1/organizations/analytics/cost and returns `SyncReportPageCursor[BetaAnalyticsCostItem]`.

*Which pair returns time bucket types?*

The two names ending in `_report` without a `user_` prefix do. A call to `client.beta.organization.analytics.usage_report.list(**params)` goes to /v1/organizations/analytics/usage_report and produces `SyncReportPageCursor[BetaAnalyticsUsageReportTimeBucket]`. A call to `client.beta.organization.analytics.cost_report.list(**params)` goes to /v1/organizations/analytics/cost_report and produces `SyncReportPageCursor[BetaAnalyticsCostReportTimeBucket]`.

*And the user reports?*

For usage, `client.beta.organization.analytics.user_usage_report.list(**params)` sends its request to /v1/organizations/analytics/user_usage_report, and the result is `SyncReportPageCursor[BetaAnalyticsUsageUsersItem]`. For cost, `client.beta.organization.analytics.user_cost_report.list(**params)` uses /v1/organizations/analytics/user_cost_report, with `SyncReportPageCursor[BetaAnalyticsCostUsersItem]` as the result.

*Do all analytics methods return the same container type?*

No. These six return `SyncReportPageCursor`. The remaining analytics methods, for summaries, users, projects, chat projects, connectors, plugins, skills and artifacts, return `SyncPageCursor`. The split does not follow the `_report` suffix: `usage` and `cost` lack that suffix and still return `SyncReportPageCursor`.

*Can I guess the item type from the method name?*

Only partly. The word order shifts for the user reports, where `user_cost_report` yields `BetaAnalyticsCostUsersItem` and `user_usage_report` yields `BetaAnalyticsUsageUsersItem`, so those two are worth memorizing.